**Making the shell find the Claude Code binary**

A shell runs commands by name from the directories on its PATH, so the folder used by Claude Code's native installer has to be listed there. That folder holds the binary `~/.local/bin/claude`, or on Windows it is `%USERPROFILE%\.local\bin`. Putting `export PATH="$PATH:$HOME/.local/bin"` into `~/.bashrc` or `~/.zshrc` and then restarting the terminal is one way to add it. This is the remedy when installation has finished and typing `claude` still produces "claude: command not found".